**Glossary for repository mounts in Claude Managed Agents**

These terms describe how a session in Claude Managed Agents (beta, header `managed-agents-2026-04-01`) receives a GitHub repository.

**`github_repository` resource.** An entry in a session's `resources` list that mounts a repository into the session sandbox. Only two of its fields are mandatory, `type` and `url`.

**`type`.** The required field that marks the kind of resource. Its value must be `"github_repository"`. C# and Go spell the field `Type`.

**`url`.** The required HTTPS address of the repository, shaped as `https://github.com/<owner>/<repo>` and ending without `.git`. An SSH URL, or any other variation, draws an `invalid_request_error`. C# writes `Url` and Go writes `URL`.

**`mount_path`.** An optional directory under `/workspace` that receives the clone. When it is absent, the clone lands in `/workspace/<repo-name>`, so `https://github.com/org/repo` ends up at `/workspace/repo`.

**`checkout`.** An optional field, `Checkout` in C# and Go, that selects what to check out. It has two shapes. `{"type": "branch", "name": "main"}` selects a branch, and `{"type": "commit", "sha": "..."}` selects one commit.

**Default branch.** The branch that a session checks out when the resource has no `checkout` value.

**Repository skills.** Skills stored in the `.claude/skills` directory at the repository's root. Mounting the repository is enough to load them. They are discovered once for each session, from the state checked out at session start, which means the `checkout` value determines the version of the skills that a session finds.